One missing point was enough to fail a mostly accurate answer: a response about voyage-code-2 gave the right model and the 17% figure, omitted its state-of-the-art results on general-purpose corpora, and was marked incorrect. Extra detail was generally tolerated when it contradicted nothing, as with an answer on image file sizes that also listed image counts and passed. Rephrasing was usually accepted too. This substance-based grading came from Claude 3.5 Sonnet, the judge of Claude 3 Haiku's answers in the recorded end-to-end evaluation of the July 2, 2024 Claude Cookbook guide on retrieval augmented generation (RAG).